# CLIENT_READY_ACK and the Zoom RTMS connection sequence

CLIENT_READY_ACK (`msg_type` 7) is the last step of the connection sequence in the Zoom plugin's manual RTMS example (anthropics/knowledge-work-plugins), and it goes over the signaling WebSocket rather than the media one. Before it, a signaling handshake response (`msg_type` 2) with `status_code` 0 leads the client to connect to `msg.media_server.server_urls.all` and send DATA_HAND_SHAKE_REQ (`msg_type` 3). The acknowledgment follows once DATA_HAND_SHAKE_RESP (`msg_type` 4) also returns `status_code` 0.

```javascript
signalingWs.send(JSON.stringify({
  msg_type: 7,              // CLIENT_READY_ACK
  rtms_stream_id: streamId
}));
```